The Vapi MCP connector includes a group of simulation tools, which Claude uses when testing Vapi voice agents before they go live. Grouped by the verb that starts each name, they include:

- Create: `create_simulation`, `create_simulation_personality`, `create_simulation_scenario`, `create_simulation_suite`
- Get: `get_simulation_run`, `get_simulation_run_item`
- List: `list_simulations`, `list_simulation_personalities`, `list_simulation_runs`, `list_simulation_scenarios`, `list_simulation_suites`

Vapi is a platform for building voice AI agents that handle phone calls.